Grace's inventory agent makes many small lookups against a warehouse system. She worries that trimming a few tiny results at a time will keep throwing away her prompt cache while saving almost no space.

The concern is valid for tool-result clearing in the Claude API (beta `context-management-2025-06-27`), which swaps old tool results for placeholders. Clearing invalidates cached prompt prefixes, and every firing incurs cache write costs. The `clear_at_least` parameter of the `clear_tool_uses_20250919` edit addresses this: it ensures that a minimum number of tokens is cleared each time, so the invalidation is worth paying for.

```python
{
    "type": "clear_tool_uses_20250919",
    "trigger": {"type": "input_tokens", "value": 30_000},
    "keep": {"type": "tool_uses", "value": 4},
    "clear_at_least": {"type": "input_tokens", "value": 10_000},
}
```

This Python configuration sets the minimum at 10,000 input tokens. After a firing, later requests can reuse the newly cached prefix.